`source IP is not in this environment's allowed_source_cidrs allowlist` is a setup error of Claude Code's self-hosted Agent Proxy. `allowed_source_cidrs` is an environment's address list, which can limit the environment to the outbound addresses it names. The fix is to add the refused machine's outbound address to that list. The refused machine can be the proxy, an orchestrator, or a runner that registers directly. An organization admin who set the list can add the address, and you can also ask your Anthropic account team to do it.